Each person on Mateo's team has a different access token, and most of them never bother to choose a cluster namespace. Mateo, a cloud administrator, needs his Claude Code plugin's server configuration to handle both cases.

The `.mcp.json` file of enterprise-devops shows how. This sample plugin is the advanced example in the plugin-structure skill, which belongs to the plugin-dev plugin in Anthropic's anthropics/claude-plugins-official repository. It passes settings and credentials to its MCP servers as environment variable references in each server's `env` field, so the file holds variable names in place of literal values. The `github-actions` server has:

```json
"GITHUB_TOKEN": "${GITHUB_TOKEN}"
```

For a fallback value, the sample uses the `${VAR:-default}` form, as in the `kubernetes` server:

```json
"K8S_NAMESPACE": "${K8S_NAMESPACE:-default}"
```

Here the fallback is the word `default`. Mateo can use the first form for tokens and the second for the namespace.